The update endpoint for Claude Platform user profiles, `POST /v1/user_profiles/{id}`, performs a partial update, so anything absent from the request is left alone. Three rules apply to what you do send. A `name` or `access_type` takes the place of the stored value. Every field included under `external_user_details` replaces its stored counterpart. `metadata` is merged one key at a time. Call the endpoint when an end customer's details or account status change, as with a company rebrand or an account that you suspend.